This 400 `invalid_request_error` relates to server-side fallback, the Claude API beta that retries refused requests on another model:

```text
fallbacks: Extra inputs are not permitted
```

It has two possible causes. The request may lack an accepted `server-side-fallback` beta, which you fix by sending `server-side-fallback-2026-07-01`. Alternatively, the platform doesn't take the `fallbacks` field, and client-side fallback is the option to use there.